A hotel chain's concierge assistant has reached 34 functions, covering spa bookings, late checkout, airport transfers and more. The developer who maintains it has been told to bring down both the bill and the response time.

His case matches two of the conditions under which the Claude Cookbook recipe "Tool search with embeddings" (November 24, 2025) suggests considering tool search. One is having more than 20 specialized tools while context usage becomes a concern. The other is that cost and latency optimization are priorities. Providing all tool definitions upfront consumes the context window, increases latency and costs, and makes it harder for Claude to find the right tool.

With tool search, Claude is given one `tool_search` tool that returns relevant tools on demand, matched by embeddings in the developer's own code. The recipe builds this with the Anthropic Python SDK and the beta header `advanced-tool-use-2025-11-20`.